**Q: Linker says `LNK2019: unresolved external symbol` and can't open `sdk.lib`. Zoom Meeting SDK, Visual Studio. Which settings?**

Two linker settings, per the Zoom plugin's Windows Meeting SDK checklist in Anthropic's knowledge-work-plugins repository. Right-click the project, choose Properties, and set Configuration to All Configurations and Platform to x64. Then make these changes:

- Under Linker → General → Additional Library Directories, add `$(SolutionDir)SDK\x64\lib`.
- Under Linker → Input → Additional Dependencies, add `sdk.lib`.

The first entry adds the SDK's library directory, and the second names the library itself. The checklist gives this fix for both symptoms, the unresolved external symbol and the message that `sdk.lib` cannot be opened.